`period` is the field of a spend limit that gives the length of the window over which the limit resets. It takes one of three values: `daily`, `weekly` or `monthly`. The limit's `amount` caps spend within each period. The field appears on every spend limit returned by `GET /v1/organizations/spend_limits`, the List Spend Limits endpoint of the Claude API, which is in beta and needs `spend-limit-reads-2026-09-26` in the `anthropic-beta` header.